**List Tunnels (`GET /v1/organizations/tunnels`)**

List Tunnels is a beta endpoint of the Anthropic Admin API, called as `GET /v1/organizations/tunnels`, that lists the MCP tunnels belonging to the caller's organization. The endpoint is deprecated. Its replacement is `/v1/tunnels` on the Claude API, and the Admin API version will be removed once a migration window has passed. New integrations should be written against `/v1/tunnels`, while existing ones keep working until the window closes.